Cleanup automation can remove a rate limit override from a Claude workspace without first checking that one exists, since clearing a limiter type with no override changes nothing. Where an override does exist, removing it makes the workspace inherit the organization's value again. The Rate Limits API (Admin API; setting limits is unavailable on Claude Platform on AWS) expresses the removal as a `value` of `null`, which is `None` in Python:

```python
client = anthropic.Anthropic()

client.organization.workspaces.rate_limits.update(
    "rlt_01NwFawrTvAijwqn8AjKVBPS",
    workspace_id="wrkspc_01JwQvzr7rXLA5AGx3HKfFUJ",
    limits=[{"type": "requests_per_minute", "value": None}],
)
```